**`Plugin path not found: <path>` in Claude Code**

When Claude Code displays `Plugin path not found: <path>`, the recovery depends on where the plugin came from. In the general case, correct the plugin path that you started the session with. A plugin synced from claude.ai is handled differently: restart Claude Code first, and after the restart run this command:

```
/reload-plugins
```

The order is restart, then reload.